A solo founder has an edited still of a woman holding his shoe, plus side and top photos of the shoe itself. He wants the actual terminal command that turns them into a vertical 12-second clip.

The QuickDesign skill (anthropics/claude-plugins-community repository) shows it for Seedance 2.0 R2V, which stands for reference-to-video. The command is `quickdesign video generate --provider seedance`, with `--reference-image` repeated once per photo:

```bash
quickdesign video generate \
  --provider seedance \
  --reference-image /path/to/banana-edit.png \
  --reference-image /path/to/product-side.jpg \
  --reference-image /path/to/product-top.jpg \
  --duration 12 \
  --aspect-ratio 9:16 --resolution 1080p \
  --prompt "@Image1 — UGC selfie. The held shoe matches @Image2 / @Image3 exactly. The woman speaks: \"...\"" \
  -o ./seg.mp4 --wait
```

The labels follow submission order. `@Image1` is the nano-banana-2 edit and sets action, pose and setting, while `@Image2` and `@Image3` are the raw product photos that anchor the shoe so it doesn't drift in motion. The clip is saved as `./seg.mp4`.